**Q: I took our S3 bucket off every Enterprise Frontier Safeguards workspace and the Claude Console now says "Draining". How long until that clears on its own?**

It won't clear by waiting. In Enterprise Frontier Safeguards (EFS, in beta), a customer-owned bucket shows as **Draining** under **Storage destinations** once the last workspace stops using it. To end that status when retiring the bucket, delete the storage destination.

For as long as it shows **Draining**, keep the bucket and Anthropic's access to it. Remove that access only after the delete finishes or your Anthropic account team tells you to. Claude Platform on AWS is the exception: there the bucket stays **Draining**, so plan on keeping both.